# Reviewer's Checklist for diligence-issue-extraction Output

Every output of the corporate-legal plugin in Anthropic's claude-for-legal repository is a draft for attorney review. A lawyer reviewing the work of its diligence-issue-extraction skill, which pulls issues from M&A data room documents, can check it against three parts of the skill's instructions.

## Downstream routing

- Did the aggregated findings reach deal-team-summary, which uses them for the deal team brief?
- Did contract-level extractions reach material-contract-schedule, where they feed the disclosure schedule?
- Did each finding that implies a discrete pre-closing action reach closing-checklist as a checklist item?

## Regulatory filings and approvals

The handoff to closing-checklist extends to regulatory items. Confirm that any of these flagged during extraction were passed along:

- HSR
- CFIUS
- foreign-investment review
- sector-specific approvals

## Successor liability

Successor liability concerns seller liabilities that can pass to the buyer. The skill tells Claude to flag five matters, and each can be put as a review question.

- Are pending or threatened tort and products-liability claims flagged?
- Are environmental matters and cleanup obligations noted?
- Is bulk-sale or fraudulent-transfer exposure addressed, including whether the seller keeps enough assets to pay its remaining creditors?
- Is the seller's plan to dissolve after closing flagged? The skill's reason is that if the seller dissolves, plaintiffs chase the buyer.
- Does the draft say whether the purchase agreement has an assumed/excluded-liabilities schedule that actually covers the known exposures?